Every Sunday night, a cleanup job behind a cover-letter generator wipes the week's records of Claude calls made through Amazon Bedrock. On a Tuesday, the developer notices that one account seems to have been sending strange requests for about three weeks, and only two days of history are left to examine.

One week of history falls short of Anthropic's recommendation. For Claude on Amazon Bedrock, Anthropic advises logging activity on at least a 30-day rolling basis, so that the most recent 30 days are always on hand. The purpose is twofold: understanding your activity and investigating potential misuse. Thirty days is a floor, so a longer window also meets the advice.

Bedrock's invocation logging service records the prompts and completions. Turning it on gives neither AWS nor Anthropic access to your content.